`artifactsDesignSystemsEnabled` set to `false` stops Claude from editing design systems in Claude Desktop on third-party (3P). A design system is a set of brand and style templates for Design and Slides. When the feature is on, Claude Desktop 20.10192.0 or later lets a user ask Claude to change a design system that the user added on the computer. While the key is `false`, Claude can't change a design system. The key itself requires Claude Desktop 19.9903.0 or later.